A few weeks ago Owen, a high school librarian, asked Claude in a chat to send him a roundup of publishing news every Wednesday. Now he wants to change it, and he has been scrolling through old conversations looking for the one where he made the request.

He can stop searching. The roundup is a scheduled task, Claude's paid-plan feature for work that repeats, and these tasks are managed in one place. Owen can get there by selecting **Scheduled** in the left sidebar, by selecting **Scheduled** under **Explore**, or by going directly to claude.ai/scheduled-task. Once there, he sees the tasks he has created and can open the Wednesday roundup to edit its instructions or cadence, pause it, run it on demand, or delete it.